**Which Zoom scope lists channels?**

Listing channels in Zoom Team Chat is the job that the OAuth scope `chat_channel:read` covers. A user-level integration typically pairs it with another scope, `chat_message:write`. These are the two scopes that the Zoom plugin's team-chat skill, part of a partner-built Claude plugin for Zoom integrations, names as typical for the Zoom Team Chat API.